Health Connect, the Android platform that collects health and fitness data from apps and wearables, is what Claude for Android uses to read a person's health information. A user who hasn't set it up yet has two ways to get it: look for it in the device settings, or download it from the Google Play Store. Claude's health features are a beta for Pro, Max, and Ultra plans, need Android 14 or later, and work only for users in the US.